Before approving a purchase order for compressors, a heating and cooling contractor wants to see how much of the quantity comes from a summer bump and whether that bump is too high.

Anthropic's Small Business plugin builds this check into its inventory-planner skill: every seasonally adjusted line shows both the current velocity (the unadjusted 28-day sales rate) and the adjusted sizing rate. The skill's seasonality reference gives this layout:

```
Compressor, 3-ton                SKU CMP-3T
  Current velocity   0.4/day (28d)
  Seasonal           1.9x — June ran 1.9x the spring rate last year
  Sizing at          0.76/day
  On hand            11 units, 14 days of cover at the seasonal rate
  Status             ORDER NOW
```

The line also carries the factor with its basis, units on hand with days of cover at the seasonal rate, and a status. Placing both rates together makes the adjustment reviewable, so a contractor who thinks 1.9x is too hot can say so before the order goes out.